`domains.retrieve` in the Python SDK reads one domain entry, a host allow or block rule, from a Claude Tag Bundle. Pass the entry's `apr_` ID positionally and the Bundle's `capp_` ID as the `bundle_id` keyword. The result exposes fields such as `domain.match.hosts`. The Claude Tag API is in beta, and only Claude Enterprise organizations have it.

```python
client = anthropic.Anthropic()

domain = client.beta.organization.claude_tag.bundles.domains.retrieve(
    "apr_01Tk7mWb4XcQ9dF2yLs8Vn3e",
    bundle_id="capp_011CZkZjLP1cWxj5EtMmdgbq",
)

print(domain.match.hosts)
```